Starting fresh, a developer building a multi-step sourcing agent for a school cafeteria supplier wants the most recent way to let Claude look up produce prices, one designed with agent loops in mind.

Of the three web search tool versions, `web_search_20260318` is the newest. It keeps dynamic filtering, in which Claude writes and runs code to discard irrelevant results before they enter the context window, and it adds response inclusion control for agentic workflows.

```python
import anthropic

client = anthropic.Anthropic()

response = client.messages.create(
    model="claude-opus-5-6",
    max_tokens=4096,
    messages=[{"role": "user", "content": "Find current wholesale apple prices."}],
    tools=[{"type": "web_search_20260318", "name": "web_search"}],
)
```

Dynamic filtering works with Claude 4.6 and later models and Claude Mythos Preview. Like `web_search_20260209`, this version is not eligible by default for Legacy ZDR (Zero Data Retention), EFS ZDR or HIPAA readiness. The third version, `web_search_20250305`, is basic search.